**When `.claude/rules/` files load**

Rules in a project's `.claude/rules/` directory that have no `paths` frontmatter, the YAML field that scopes a rule to matching files, are loaded by Claude Code at launch. They carry the same priority as `.claude/CLAUDE.md`. A subdirectory's own `.claude/rules/` files follow different timing: they load on demand, like that subdirectory's CLAUDE.md, which loads once Claude reads, writes, or edits another file there.